`strictKnownMarketplaces` and `blockedMarketplaces` are Claude Code's policy lists for plugin marketplaces: the first is the allowlist and the second is the blocklist. Each is an array of marketplace source objects. The allowlist below admits one GitHub owner and one internal host. Its `owner/*` form of `repo` requires Claude Code v2.1.223 or later.

```json
{
  "strictKnownMarketplaces": [
    { "source": "github", "repo": "your-org/*" },
    { "source": "hostPattern", "hostPattern": "^git\\.example\\.com$" }
  ]
}
```